**Q: Which algorithm and library does the Zoom plugin's co-browsing example use to sign the Cobrowse token, and how long does the token last?**

Signing happens on the server with HS256, through `KJUR.jws.JWS.sign` from the `jsrsasign` library, using the secret in `process.env.ZOOM_SDK_SECRET`. In that example, from the customer support co-browsing guide of the Zoom plugin in anthropics/knowledge-work-plugins, the token expires after 2 hours. The issue time `iat` is in seconds, which is why `Date.now()` is divided by 1000, and `exp` adds `60 * 60 * 2` seconds to it. Below, `payload` is the object holding the token's fields, including `iat` and `exp`.

```javascript
const { KJUR } = require('jsrsasign');

const iat = Math.floor(Date.now() / 1000);
const exp = iat + 60 * 60 * 2; // 2 hours

const token = KJUR.jws.JWS.sign('HS256',
  JSON.stringify({ alg: 'HS256', typ: 'JWT' }),
  JSON.stringify(payload),
  process.env.ZOOM_SDK_SECRET
);
```